**`usage` and `stats` on a Bedrock session**

`usage` and `stats` hold the consumption and timing figures in Anthropic's example Managed Agents session on Amazon Bedrock, returned by the Claude API's beta Archive Session endpoint. `stats` has only `active_seconds` and `duration_seconds`. `usage` covers tokens, list cost and server tool requests, with the `list_cost` `amount` written as a string:

```json
"usage": {
  "active_seconds": 0,
  "cache_creation": {
    "ephemeral_1h_input_tokens": 0,
    "ephemeral_5m_input_tokens": 0
  },
  "cache_read_input_tokens": 0,
  "input_tokens": 0,
  "list_cost": {
    "amount": "2500",
    "currency": "USD"
  },
  "output_tokens": 0,
  "server_tool_use": {
    "web_fetch_requests": 0,
    "web_search_requests": 3
  }
}
```